**Self-test: support facts for the SDK browser and computer toolsets**

Answer each question before reading on. All of them concern the toolset classes in Anthropic's Python and TypeScript SDKs that let Claude operate a web browser or a desktop.

**1. An agent must click through a desktop application. Which tool fits, and what does Claude work with?**
The computer use tool fits. Claude is given screenshots of the desktop and controls the mouse and keyboard. The computer toolset class, in beta in both SDKs, runs it.

**2. How many Haiku models are supported?**
One is supported: `claude-haiku-5-5`.

**3. Name the supported Sonnet models.**
They are `claude-sonnet-5`, `claude-sonnet-5-5` and `claude-sonnet-5-6`.

**4. Is any Opus model with a version number below 5 supported?**
Yes, `claude-opus-4-8` is. The other Opus entries are `claude-opus-5`, `claude-opus-5-5` and `claude-opus-5-6`.

**5. A colleague wants a Fable or Mythos model. What are the choices?**
Each family has three. Fable offers `claude-fable-5`, `claude-fable-5-1` and `claude-fable-5-2`. Mythos offers `claude-mythos-5`, `claude-mythos-5-1` and `claude-mythos-5-2`.

**6. On which platform are the toolsets out of beta?**
They are out of beta on none of them. Beta status applies on the Claude API, Claude Platform on AWS, Amazon Bedrock, Microsoft Foundry and Claude Models on Google Cloud.

**7. Does Google Cloud support depend on who manages the models?**
No. Claude Models on Google Cloud is supported, in beta, in both the Anthropic managed and the Google managed form.